**Q: My Python agent works through a queue, and input tokens keep piling up the further it gets. How do I cap that?**

Turn on automatic context compaction. In the Anthropic Python SDK (0.74.1 or later), the `compaction_control` parameter summarizes the conversation and clears the history when token usage exceeds a threshold you can configure.

The Claude Cookbook tutorial of November 24, 2025 showed this on a queue of support tickets: input tokens stay bounded, because they reset after each compaction instead of accumulating to 100k+ as more tickets are processed. The turns right after its two compactions took 1,774 and 2,077 input tokens.

SDK-based compaction is useful with an older model or when you want a cheaper model to write the summaries. With Opus 4.6, server-side compaction is recommended.